**One value, repeated on every enabled member**

Options that were attached to an older computer use `tools` entry do not all carry over to the Claude API's `computer_toolset_20260801`. Those that toolset entries don't support have to be removed during migration. One is moved rather than discarded: it leaves the entry itself, goes into the per-member `configs` object, and must be identical across all enabled member tools. That option is `defer_loading`.